**My git credential helper used to pick up Claude Code's API key when Claude Code ran git in the background. After updating it comes up empty. Is something broken?**

That is an intended change in Claude Code 2.1.323. From that version, Claude Code runs its own ripgrep and most of its internal git commands without most of its sign-in tokens and API keys. A credential helper or a git hook that runs underneath one of those internal git commands therefore no longer finds them. Note the two uses of "most": the changelog covers most internal git commands and most of the tokens and keys, and does not claim every one.